# How to Build a Routing Workflow for Video Scripts with Claude

This guide sets up a routing workflow, a pattern in which Claude first classifies a request and a specialized prompt then handles it. The example application generates social media video scripts from a topic that the user enters.

**Step 1: List the content types.** Begin by deciding which kinds of content the application might need to handle. A video script generator could use these six:

- Entertainment
- Educational
- Comedy
- Personal vlog
- Reviews
- Storytelling

**Step 2: Write one prompt per category.** Each prompt should capture the tone and approach that suit its category. Write it as a template and mark the spot for the user's input with a placeholder such as `[TOPIC]`. The Entertainment template might read:

```
Write a high-energy, culturally-relevant script about [TOPIC] using trendy language and engaging hooks that balance entertainment value with insider insights.
```

Repeat the exercise for the other five categories so that every label leads to a prompt of its own.

**Step 3: Make the categorization call.** Send Claude the user's topic along with a categorization prompt that asks it to classify the content type. This call produces a category, not a script.

**Step 4: Make the generation call.** Look up the template that matches the category Claude returned, replace `[TOPIC]` with the user's topic, and send the result to Claude in a second, separate call. The reply to this call is the actual script.

If a user enters "surfing" and the first call comes back with "Entertainment", the second call carries the template above with "surfing" in place of `[TOPIC]`.